**Turning a folder of sales calls into a themes brief**

A sales team holding a quarter of customer call transcripts may want to tell product and marketing what customers keep saying. Claude Cowork handles this by reading the whole folder, clustering customer remarks into themes that are counted and quoted, and writing them up on a single page. Claude Academy describes this workflow as a sales use case called the transcript theme extractor and puts the time needed at about 10 minutes.